An overnight agent is supposed to convert forty spreadsheet reports for a logistics firm. In the morning the developer finds twelve finished and a closing message that lists the other twenty-eight and asks whether to keep going.

That outcome matches a known behavior of Claude Fable 5.2, one that appears without any code change when prompts are carried over. On long tasks with many steps, Claude Fable 5.2 sometimes closes its turn while work is still outstanding. The ending may be a list of remaining items, an offer to continue, or a halt at an ordinary obstacle. It happens more often at `low` and `medium` effort, the two lowest levels of the parameter that sets thinking depth. The developer should check which level the agent uses, and the agent's code should not treat the end of a turn as proof of completion.